**`strictKnownMarketplaces` and `blockedMarketplaces`**

These two Claude Code managed settings, set by an organization's administrator, control the sources of plugin marketplaces (the catalogs that plugins install from). `strictKnownMarketplaces` is an allowlist and `blockedMarketplaces` is a blocklist. Either one can produce the message `Marketplace source '<source>' is blocked by enterprise policy`. When that message goes on to include `Allowed sources: <list>`, the allowlist caused the block, not the blocklist.